**Is it safe to update a Claude Managed Agents agent while long sessions are in flight, or should I drain them first?**

Updating the agent does not alter those sessions, so they can keep running. In Managed Agents (beta), a session pins to an agent version at the moment it is created, and versions are immutable. An update that actually changes the agent, such as a tweaked prompt or an added tool, produces a new version rather than modifying the one in use.

In-flight sessions therefore keep their pinned version. New sessions get the latest version unless they pin one explicitly with `{type: "agent", id, version}`. Make the update with `POST /v1/agents/{id}`; for an agent managed with `ant apply`, edit its file and re-run that command instead.